**Q: New Claude Tag admin here. One row in our Auto-join channels table says "Auto-join only." What does that mean, and is it missing something?**

Nothing is missing. Each row in Claude Tag's **Auto-join channels** table is one channel name pattern, added with **Add pattern**. A row can optionally carry bundles, which belong to your Claude organization and hold credentials. A row's bundles attach in every matching Slack channel that Claude is in.

**Auto-join only** marks a row with no bundles. Claude joins matching channels whether or not the row carries any, so the label doesn't affect joining. To edit a row's pattern or its bundles, you need to be an Owner of your Claude organization.